Moving a Messages API workload among the Claude API, Claude Platform on AWS and Claude Models on Google Cloud (Anthropic managed) raises the question of whether the model keeps its data residency support, meaning the ability to choose where inference runs with `inference_geo`. Some models drop off certain platforms' lists, such as the Mythos models on Claude Platform on AWS. Three that appear on all of the lists are Claude Fable 5, Fable 5.1 and Fable 5.2.